`text_delta` and `input_json_delta` were the two kinds of incremental update, or delta, that a client could find while reading a streamed Claude API response, as listed in the Claude documentation behind the July 2, 2024 Claude Cookbook guide on retrieval augmented generation (RAG). The streaming event that contained either one was `content_block_delta`. The count of two reflects that documentation as the guide used it.